Orchestrated runs under $100 were available on Anthropic's internal defect-search benchmark on Claude Managed Agents, at a large loss in quality. A Claude Opus 5.5 orchestrator spent $47 per run for a mean F1 of 0.677, Claude Fable 5.2 spent $85 for 0.716, and Claude Fable 5.1 spent $88 for 0.687. Those results came from using Claude Haiku 5.5 as the subagent model. They exceeded Claude Haiku 5.5 working alone (0.577, $25) yet stayed well under the 0.825 or better that the costlier Claude Sonnet 5.5 subagents delivered.